**The TypeScript "always allow" pattern in the Claude Agent SDK**

The "always allow" pattern in a TypeScript `canUseTool` approval callback destructures `{ suggestions = [] }` from the third argument, filters those `PermissionUpdate` entries for the `localSettings` destination, and returns them in `updatedPermissions`. Skip the choice for a request whose options carry `suppressAlwaysAllowRule: true`, a hint that requires Agent SDK v0.3.268 or later. Here `askUser` stands in for the application's prompt UI.

```typescript
canUseTool: async (toolName, input, { suggestions = [] }) => {
  const choice = await askUser(`Allow ${toolName}?`, ["once", "always", "no"]);

  if (choice === "always") {
    const persist = suggestions.filter(
      (s) => s.destination === "localSettings"
    );
    return {
      behavior: "allow",
      updatedInput: input,
      updatedPermissions: persist
    };
  }
  if (choice === "once") {
    return { behavior: "allow", updatedInput: input };
  }
  return { behavior: "deny", message: "User declined" };
};
```